**Got `thread_fingerprint_mismatch` on turn six after a config reload. How do I work out what changed?**

The error message itself names the fields that differ, so start there. On the Claude API, message threads (beta, header `message-threads-2026-08-12`) hold a conversation server-side and store a fingerprint of the request's fixed fields. When a later request carries a fixed field whose value doesn't match the stored one, you get a 400 with `error_code` `thread_fingerprint_mismatch`.

There are two ways forward. If the reload changed the field by accident, restore the original value and continue, since this error leaves the thread unchanged and uses no tokens. If you want the new value, start a new thread with it, because an existing thread can't take a different value for a fixed field.